What follows the words "not allowed to" separates two vault-related 403 errors that the Claude API sends to a `limited` Claude Managed Agents cloud sandbox (beta, `managed-agents-2026-04-01`). A vault credential request refused over the values in its `auth` field, written `Auth` in C# and Go, gets a message beginning `Requests sent from a sandbox with restricted network access are not allowed to set`. A request creating or updating a vault or vault credential can instead get `Requests sent from a sandbox with restricted network access are not allowed to use this endpoint.` at the start.